AdvisorWorld Reference Data, a Claude marketplace plugin for U.S. state tax reference data, provides seven tools. Its listing gives them in alphabetical order:

- `compare_estate_tax`
- `compare_states`
- `compute_state_tax`
- `dataset_info`
- `estate_dataset_info`
- `get_estate_tax_profile`
- `get_state_tax_profile`

Each of the seven is read-only, works without an account or API key, and supplies reference information that is not tax or legal advice.